**Startup warning for `--allowedTools`, `--disallowedTools` and `--tools` in Claude Code**

The Claude Code command-line options `--allowedTools`, `--disallowedTools` and `--tools` gained a check in version 2.1.326 (November 16, 2026). When the value passed to any of them has an entry that doesn't look like a complete rule, Claude Code shows a warning at startup. All three options are covered:

```
--allowedTools
--disallowedTools
--tools
```